On Friday afternoon, a backend engineer sits down to fill in his weekly status note and finds that Monday and Tuesday are a blur. He would rather ask a question than scroll through five days of history.

The Find Your Great connector on the Claude marketplace fits this moment. Find Your Great is a product that builds a record of a person's accomplishments from Slack, GitHub, Linear and meetings. The connector gives Claude read-only access to that record, which lets the engineer ask about his own work in plain language instead of reconstructing it from memory. He can type "What did I work on this week?" in ordinary words. Read-only means Claude can look at the record but not change it. He needs a Find Your Great account with at least one work integration connected.